**`inference_hooks_config_updated` and `inference_hooks_config_deleted`**

Both of these Claude Compliance API activity types concern an organization's configuration of Inference hooks, the feature that sends prompts, responses and files or their details to an endpoint and waits for a verdict. `inference_hooks_config_updated` records that the configuration was created or updated, so one type covers both events. `inference_hooks_config_deleted` records that the configuration was removed for the organization. They are returned by `GET /v1/compliance/activities`.